**Q: A colleague gave me edit access to their artifact. If I ask Claude Code to change it, do I end up with a duplicate? And what happened to emoji favicons?**

Claude Code 2.1.275 (September 17, 2026) improved the Artifact tool's guidance so that Claude updates a shared artifact in place when you were given edit access to it, instead of publishing a separate copy.

The emoji favicon was replaced in the same release: on a first publish, the Artifact tool was changed to ask for a one-word tab icon.

A third change helps with sharing questions. The tool's publish and read results began to say who can open the page and what the owner's Share menu offers.